A voice-ordering kiosk for a coffee chain uses Claude Sonnet 5.5, and its developer wants the model to skip reasoning before it starts a reply. He set the thinking type to `"disabled"` and got a 400 error back.

Claude Sonnet 5.5 rejects the `"disabled"` type with a 400 error. The model uses adaptive thinking, in which it decides how much to think, steered by the effort parameter, and this is on by default. To turn off up-front thinking, the request should carry the lowest thinking setting:

```
thinking: {type: "between_tools"}
```

One condition applies: the setting must be sent at `high` effort or below. The default effort for Claude Sonnet 5.5 on the Claude API is `high`, which falls inside that range, so the kiosk developer can replace `"disabled"` with `"between_tools"` and leave effort at its default.